**Tools, budgets and events added to the Anthropic PHP SDK, April to June 2026**

Token budgets and `user_profiles` were added to the Anthropic PHP SDK in version 0.16.0 (2026-04-16). The cache diagnostics beta came in 0.22.0 (2026-05-13). The `code_execution_20260120` tool was added in 0.30.0 (2026-06-18), and `system.message` streaming events in 0.31.0 (2026-06-24). Version 0.32.0 (2026-06-29) added support for the 20260318 web fetch tool.